**Why a delivered AWS setting can wait for user approval**

Where a setting comes from decides whether a user of Claude Desktop on 3P, the third-party inference deployment, must approve it. Values from the Enterprise Admin Console, an MDM profile or the local configuration file take effect without approval. Values from a bootstrap server wait for the user, except when the server's address was set by machine-scoped device management; `trustBootstrapDelivery` can override this default. The behavior is labeled "consent required", and among the keys that have it are `inferenceBedrockAwsCliPath`, `inferenceBedrockAwsDir`, `inferenceBedrockProfile` and `inferenceBedrockSsoRoleName`.